Adding, listing, changing the role of, and removing file collaborators are the four actions spelled out in a group of tool names: `canvas_add_file_collaborators`, `canvas_list_file_collaborators`, `canvas_modify_file_collaborator_role`, and `canvas_remove_file_collaborator`. These canvas collaborator tools number exactly four, and they come with Zoom for Claude, the Claude marketplace connector for searching, recapping, and acting on Zoom meetings.